**Letting a mod call a bundled write tool**

When a call that a mod makes itself to a bundled Microsoft 365 or GitHub write tool is refused in Claude Desktop on a third-party (3P) deployment, switching to Auto mode will not help, because the refusal applies in that mode as well. Claude Desktop stops refusing such calls only when the tool has been allowed in the per-tool policy of the built-in server's `managedMcpServers` entry, which is the `toolPolicy` setting.